**Five mistakes to avoid with limits on Claude Models on Google Cloud (Anthropic managed)**

**1. Reading the usage tier off the badge.** The Rate limits page in the Claude Console labels every organization on this offering **Custom tier**. The label stays the same whichever usage tier applies.

**2. Counting cached tokens as input.** In the **Request higher limits** form, **Input** should exclude tokens read from the cache. For most models, they don't count toward input-token limits, a behavior known as cache-aware ITPM (input tokens per minute). The form wants peak tokens per minute, so a daily total is wrong too.

**3. Assuming each model gets its own number fields.** The **Input** and **Output** peaks apply to every model picked in **Which models?**. Put different figures for a model in the use-case field. All fields are required, approximate numbers are fine, and **Expected monthly spend** is a whole number of US dollars.

**4. Forgetting to mention the spend cap.** A higher-limits request is also how you raise your tier's monthly spend cap or regain access before the next month. Say so in **What are you building, and why do you need higher limits?**. An organization that has HIPAA readiness enabled, a zero data retention (ZDR) arrangement, or customer-managed encryption keys (CMEK) turned on can't use the form and goes to its Anthropic account representative or sales.

**5. Treating a workspace as a team boundary.** IAM roles granted on a Google Cloud project open all of its workspaces to the team. Restricting one team's spend takes a dedicated project and a limit on that project's Anthropic organization.